A dry cleaner's ticket printer takes the JSON that `claude-sonnet-5-6` extracts from drop-off notes and prints the third value as the pickup date. After someone made `stain_note` optional, a few tickets started showing "red wine, left cuff" in the date box.

The app uses structured outputs on the Claude API, which constrain Claude's JSON to a schema, but the order guarantee is narrow. In JSON outputs, only required properties keep the sequence of the schema's `properties`. Optional ones can land anywhere with most schemas, and strict tool inputs can come in any order. The printer code should fetch each value by name:

```python
ticket = json.loads(text)
pickup = ticket["pickup_date"]
note = ticket.get("stain_note")
```

Written this way, the date prints correctly wherever the stain note happens to fall. Some rules differ on Claude 5.5 and earlier models.